**Q: We've been paying for Claude Team for a while. If we're in Claude Startups, we get the free year too, right?**

No, not under the terms Anthropic announced on October 6, 2026. The free year of the Claude Team plan offered to Claude Startups members is for companies new to Team, so a company already on that plan does not meet the stated condition. For a member company that is new to Team, the benefit covers up to five Premium seats for the year. Anthropic also noted on October 13, 2026 that the current Claude Startups cohort was full and that new applications were not being accepted at that time.